Stopping Claude Tag from performing one action on a service by refusing a single path or HTTP method may leave a gap: a different path or method could do the same thing. There is a second cost in an environment hosted by Anthropic. Agent Proxy decrypts traffic to the unblocked part of the host, which can make some tools fail. For both reasons, the preferred choice is a block entry on the entire host whenever possible. Block entries are Bundle domain entries in the beta Claude Tag API, which only Claude Enterprise organizations can access.